Trellix provides a Claude Compliance API integration that checks all chat content, artifacts, and responses against privacy policies the customer defines. The checks run on Trellix's Data Security Engine, and the integration creates detection and audit events in Trellix Helix. Customer-specific patterns and policies already defined for endpoint, server, and collaboration software are applied to Claude as well. The Compliance API exposes conversation content for Claude Enterprise; for Claude Platform, prompts and model responses are not available through it.